Marta builds booking software for a chain of veterinary clinics and has never called a language model from code. She wants hands-on lessons that begin with the basics of Claude, and she would rather learn from Anthropic's own material.

The "Anthropic API fundamentals" course fits that need. It is in Anthropic's GitHub repository anthropics/courses, in the folder `anthropic_api_fundamentals`. The course is a series of notebook tutorials that cover the essentials of working with Claude models and the Anthropic SDK.

It suits a beginner because the repository's README, which lists five courses, suggests completing this one first, before the Prompt engineering interactive tutorial. Marta can start at `anthropic_api_fundamentals/README.md`. The repository also notes that its courses often favor Claude 3 Haiku, which it calls Anthropic's lowest-cost model, to keep API costs down for students. Other Claude models can be used instead.